The address `mcp.lumnia.com` is where the Lumnia connector connects. That connector is one of two items listed under "What's included" on a Claude marketplace page, and the other item is called `lumnia-requests`. Together, the pair make up the Lumnia plugin for Claude, which lets users draft legal requests, shortlist law firms and compare proposals.